**A `/wrap-up` run from first line to last**

The `wrap-up` skill in the anthropics/launch-your-agent repository closes out a Claude Managed Agents build in six steps whose order is fixed.

**First**, Claude congratulates the founder in one or two sentences.

**Second**, it refreshes `agent-overview.html` and opens it in the founder's browser. The page already exists from the build, so Claude edits just the slots that changed instead of rewriting the file. Those slots are the status pill, the IDs and stat cells, run-log rows, eval verdicts, the schedule, Console links and the v1/v2 next directions. Styling stays in `overview.css`, which is linked and never inlined. Should either file be missing, Claude copies the CSS from the launch-your-agent skill's `references/` folder and only then writes the HTML, once.

**Third** comes "Here's what you built". This table gives each Managed Agents primitive that now exists its own row, with an emoji, what the primitive is, what it is set to, its live ID and the card on the page that shows it. Primitives that were deliberately left unused get muted rows pointing to NEXT-DIRECTIONS. A run log table follows, listing run, rubric version, verdict and a one-line note.

**Fourth** is "Here's what's next", and **fifth** is the hygiene sweep.

**Sixth**, Claude ends on one short line with three messages. Everything lives in the founder's Console (platform.claude.com → Managed Agents, in the key's workspace). The folder can recreate the agent anywhere by way of `LAUNCH.md`. The founder can rerun `/wrap-up` whenever they want a fresh picture.